To stop Claude Code from updating by any route, even when someone types `claude update` by hand, version 2.1.118 introduced a control that goes further than `DISABLE_AUTOUPDATER`. It takes the form of an environment variable and blocks every update path completely. The name of this stricter variable is `DISABLE_UPDATES`.